**Where to start in the Coinbase plugin**

When a request could be served by more than one Coinbase product, the right product has to be identified and its workflows loaded. The Coinbase plugin in the Claude marketplace has a designated starting point for this, which also covers Coinbase setup and product selection. Product-specific skills take care of connections, while the job of finding the product goes to the skill named `coinbase`.